**Q: Which apps can I actually hook up to Claude? A few examples would help.**

Anthropic's October 31, 2025 article "What is Model Context Protocol?" names several Claude Connectors. A Connector is an MCP Server that you connect to from Claude, and MCP (Model Context Protocol) is the open standard that defines how LLMs communicate with external systems. The examples, with the purpose given for each:

- Notion: workspace documentation
- Linear: issue tracking
- Stripe: payment data
- Canva and Figma: design assistance
- Hubspot: automating CRM tasks
- Sentry: error tracking

That list is only a sample. Anthropic closes it with "...and many more," so an app missing from these seven may still have a Connector.